**External MCP servers as an alternative to custom tools (Claude Agent SDK)**

External MCP servers, such as filesystem, GitHub or Slack servers, are something a Claude Agent SDK application can connect to instead of building its own tools. They are the counterpart to the SDK's in-process MCP server, where the developer writes each custom tool's name, description, input schema and handler with `@tool` in Python or `tool()` in TypeScript and then wraps the tools with `create_sdk_mcp_server` or `createSdkMcpServer`. With an external server, the application connects to that server and does not write the tools itself.